Manual uploads can be skipped when the files for a project already live in Google Drive. A group turning a paper into a talk in Claude.ai may prefer that Claude retrieve the relevant research materials itself instead of having someone click the (+) button or drag each file into the chat. Enabling the Google Drive integration gives Claude that ability.